Keiko is adding retry logic to an interceptor in the Anthropic SDK for Java. On a failed attempt her code looks at the reply, decides to try again and moves on; on the last attempt it hands back the reply it has already read. She wants to know what a reviewer will check.

Two of the repository-specific rules in REVIEW.md of anthropics/anthropic-sdk-java apply, and both produce Important findings. First, an `HttpResponse` that a client, backend or interceptor neither returns nor closes on a path that retries or throws is reported, so each abandoned attempt's response must be closed. Second, a request or response body that code reads and then also sends or returns, with no `buffered()` first, is reported. Because Keiko reads the body and then returns it, she calls `buffered()` before the read.